**Reference table: which Plugins API endpoints need the customer-managed encryption key**

Some Claude Enterprise organizations encrypt their data with a customer-managed encryption key. For the Plugins API, which manages an organization's plugins and is offered to Claude Enterprise only, the state of that key decides which requests can complete. In the table, "key error" means HTTP `400` with `cmek_key_disabled` or `cmek_key_network_blocked`.

| Task | Request | While the key is unavailable |
| --- | --- | --- |
| Create a plugin | `POST /v1/organizations/plugins` | Key error |
| Add a version | `POST /v1/organizations/plugins/{plugin_id}/versions` | Key error |
| Promote or roll back | `POST /v1/organizations/plugins/{plugin_id}`, changing the served version | Key error |
| Fetch an archive | `GET /v1/organizations/plugins/{plugin_id}/versions/{version}/content` | Key error |
| Read, set, or remove installation settings | `GET .../installation_settings`, `POST` or `DELETE .../installation_settings/{target}` | Works normally |

**Reading the rows.** Both kinds of upload stop, so neither a new plugin nor a new version of an existing one can be published. The served version, meaning the version that members receive, cannot be moved forward or backward through the API. The archive row shows that a `GET` is not automatically safe: a version's files are encrypted with the key, and the download is refused without it.

Installation settings are the exception among these tasks. They determine who can use an organization-owned plugin, for the whole organization or for one group, and they can still be read and edited while the four tasks above them fail.

A `503` is also possible on the affected requests.

**Getting back to normal.** Every key error in the table has the same remedy. Once the organization's customer-managed encryption key is restored, uploads, served-version changes, and downloads no longer fail for this reason.